Lower memory use in exchange for no accumulated final message: that is the trade a Python developer makes by stepping below the recommended streaming helper for the Claude API. The trade makes sense when raw events are all that the code consumes. In the Anthropic Python SDK, the lighter option is selected by passing `stream=True` to `client.messages.create()`. Code that wants `text_stream` or `get_final_message()` should stay with `client.messages.stream()`, the helper that accumulates state and exposes both.